Mariana, a data analyst, works on a remote machine through Claude Desktop. One morning the connection drops with an error. Her habit is to close the app, reopen it and hope for the best.

Claude Desktop reports SSH problems with specific messages, so the message is the place to start. When an SSH session in Claude Desktop fails to connect or stops, she should first follow any instructions shown in the message itself.

If the message has no instructions, or it comes back after she followed them, she looks up what it means on the Claude Desktop SSH troubleshooting page in the Claude Code docs. She searches for either the error's title or the short reason printed after `Connection failed:`. When the message names her machine, she replaces that name with `<host>` in the search, so an error about `devbox` becomes `Couldn’t connect to <host>`.